To see which Zoom Room locations exist, or to add a new one, an integration calls the same Zoom Rooms API path and varies only the HTTP method. Relative to `https://api.zoom.us/v2`, the two requests are:

```
GET  /rooms/locations
POST /rooms/locations
```

According to the endpoint inventory in the Zoom plugin for Claude (`rooms.md`), the listing request is the operation `listZRLocations` and the request that adds a location is `addAZRLocation`.